Core Maintainers of the Model Context Protocol (MCP) hold approval authority over the lifecycle of specification features. They approve deprecations, removal timing, extensions, restorations to Active, and expedited removals (deprecation windows shortened because of an active security risk). These approvals are made under the MCP governance decision process, and they are subject to Lead Maintainer veto, so a Core Maintainer decision on any of the five can be blocked.